**Turning tab-separated tickets into text and label records**

Labeled insurance support tickets need a structured form before a classifier can be tested on them. In the Python code of Anthropic's Claude Cookbook guide "Classification with Claude" (May 19, 2024), the tickets sit in `./data/train.tsv` and `./data/test.tsv`. Both files are tab-separated, so pandas reads them with `sep="\t"`. Every row then becomes one dictionary holding the ticket wording under `"text"` and its category under `"label"`. The row-by-row conversion shown on the last line is the body of the helper that the guide names `dataframe_to_dict_list`.

```python
import pandas as pd

df = pd.read_csv("./data/train.tsv", sep="\t")
df.apply(lambda x: {"text": x["text"], "label": x["label"]}, axis=1).tolist()
```